Why does a long Claude API conversation hold more input than its visible questions and answers suggest? The blocks from Claude's thinking on earlier turns stay in the conversation, and they count as input. A developer who needs that context space back for new messages or tool results can recover it with the feature called thinking block clearing.